# Worked example: from one EU AI Act brief to a team skill in Claude Cowork

A legal team has the final text of the EU AI Act and wants a compliance brief, a document stating what changed, which provisions apply and what must be done by when. Claude Cowork produces it by reading the regulation against the team's product descriptions and current policies.

**The folder.** The regulation, product descriptions and policies sit in `Regulatory/EU-AI-Act`. The team's lawyer adds it in the Claude desktop app and saves it as a project, which keeps product context, instructions and memory attached for whichever regulation comes next.

**The request.** Her prompt has four parts:

- read the rule "against our product descriptions and current policies", so that the brief discusses her company's products by name
- report "what changed from the prior rule", so that new obligations lead the document
- state which provisions apply and why
- give "what we need to do and by when", so that every applicable provision becomes a dated task

Claude writes the brief and an action table to the folder.

**Adding house rules.** She then tells Claude the team's jurisdictions and memo format. To keep those standards for later runs, she sends:

```
Make what we've done in this task so far into a skill called /applicability-brief.
```

She reviews the skill and saves it, a step that is needed only if Claude hasn't already saved it.

**Sharing.** `/applicability-brief` now carries the jurisdictions and the memo format. She shares it with colleagues in product, privacy and compliance, so that they all read the same brief and the action table keeps one structure each time a rule drops.